Devon, a freelance web designer on the Pro plan, left a long Claude Code conversation about a client's storefront untouched and now wants to return for one small fix. He worries that reopening it will eat into the allowance he needs for the afternoon, so he has been pasting old notes into fresh sessions.

Claude Code 2.1.304, released October 19, 2026, added a warning for this case on Pro and Max plans. It appears when resuming an inactive conversation would use a noticeable share of the 5-hour usage limit, and it offers two choices. Devon can resume anyway, or he can start a new conversation, in which Claude can look up the previous one if he refers to it. For a small fix, he can pick the new conversation and mention the earlier storefront discussion when he needs something from it.